# How to move a Claude Code mod's counter into `$.state`

A mod is a Claude Code plugin whose JavaScript can draw panes and buttons through a `ui.render` hook. `$.state` gives a mod values that last for the session, survive a reload of the module, and redraw on their own. A `ui.render` hook that reads a value subscribes to it, so each write redraws that site without a call to `$.ui.invalidate`. Setup has three steps, shown here for a mod named `hello-tabs`.

**1. Declare the values.** Save a TypeScript declaration file as `hello-tabs/types/index.d.ts`. The outer key is the plugin's name, and each entry beneath it pairs a value with its type.

```typescript
declare module 'claude-code' {
  interface PluginState {
    'hello-tabs': {
      tab: 'one' | 'two'
      count: number
    }
  }
}
```

**2. Point the manifest at that file.** Add a `types` field to `hello-tabs/.claude-plugin/plugin.json` so that `claude plugin validate` can check your code against the declarations.

```json
{
  "name": "hello-tabs",
  "version": "0.1.0",
  "description": "Opens a pane with two tabs and a counter",
  "author": { "name": "Your Name" },
  "types": "./types/index.d.ts"
}
```

**3. Define, read, and write each value.** Three helpers call `$.state.get` and `$.state.set` on your behalf. `atom` names a value and sets its default, `read` returns the value, and `update` writes it.

```javascript
import { atom, read, update } from 'claude-code'

// Top of the module
const count = atom({ plugin: 'hello-tabs', key: 'count' }, 0)

// Inside the ui.render hook
const n = await read($, count)

// On a Button
onPress: () => update($, count, (value) => value + 1)
```

Each press now adds one, and Claude Code runs the `ui.render` hook again because that hook read `count`.